**Q: Am I right that the Twilio Feature Factory project ended up as a Claude Code plugin that other developers can benefit from?**

Yes. The output of the Feature Factory, the self-learning development system that Twilio's Michael Carpenter built with Claude Code, is a Claude Code plugin. Anthropic's customer Q&A lists 425 API tools packaged into it.

Carpenter, Director of Product on Twilio's Programmable Voice team, described its purpose this way: "The plugin packages hundreds of hours of accumulated Twilio knowledge so any developer can use Claude Code with Twilio and get the benefit of everything the system has ever learned." In his telling, the plugin is the product of the whole learning system, which captured Twilio domain knowledge from his working sessions.